**`mcpdo tools/call --load`**

`tools/call --load` runs the load mode of the MCP Inspector's one-shot CLI against an open `mcpdo` connection. Flags, defaults, thresholds and summary fields are the same as in that CLI.

```bash
# 20 calls in flight for 30 seconds
mcpdo @my-server tools/call search query:=mcp --load --load-concurrency 20 --load-duration 30
```

The experimental `mcpdo` client executes the run inside its background daemon, so later commands on the same connection wait for it. Pressing Ctrl+C cancels the in-flight calls and prints no summary.